Kwame is writing tests for a small Node.js service that listens for Zoom events at a logistics firm. He needs to know what status codes the endpoint should return for a forged request and for a genuine one.

The Express.js quick-start handler in the `setup-zoom-webhooks` skill, part of the partner-built Zoom plugin for Claude in anthropics/knowledge-work-plugins, handles `POST /webhook`. When the `x-zm-signature` header does not match the hash computed from the request, it replies with HTTP 401 and the text "Invalid signature":

```javascript
if (signature !== `v0=${hash}`) {
  return res.status(401).send('Invalid signature');
}
```

A valid request has its `event` and `payload` fields read from the JSON body, the event name is logged, and the reply is HTTP 200:

```javascript
const { event, payload } = req.body;
console.log(`Received: ${event}`);

res.status(200).send();
```

Kwame's two tests expect 401 and 200.